**Environment checklist for a Linked billing sandbox?**

*Writing the container entrypoint. Which variables to set, which to remove?*

Set two so that the client loads the customer's profile: `ANTHROPIC_CONFIG_DIR` gets the path of the configuration directory that holds `configs/customer.json` and `credentials/customer.json`, and `ANTHROPIC_PROFILE` gets `customer`.

```bash
export ANTHROPIC_CONFIG_DIR=/path/to/config
export ANTHROPIC_PROFILE=customer
unset ANTHROPIC_API_KEY ANTHROPIC_AUTH_TOKEN CLAUDE_CODE_OAUTH_TOKEN
```

Any other credential can take precedence over the profile, so all of them have to go. That includes `ANTHROPIC_API_KEY`, `ANTHROPIC_AUTH_TOKEN`, and Claude Code's `CLAUDE_CODE_OAUTH_TOKEN`. Claude Code's `apiKeyHelper` is a setting and not a variable, so clear it separately. The list isn't exhaustive: unset any other credential in the sandbox too. This setup belongs to Linked billing in the Claude Platform OAuth beta.